**I went hunting for a "tokens saved" field in Claude's `count_tokens` output and see only two numbers. What am I supposed to do with them?**

Subtract one from the other. When you send `context_management` to the Claude API's token counting endpoint (context editing beta, header `context-management-2025-06-27`), the response gives the size before clearing in `context_management.original_input_tokens` and the size after clearing in `input_tokens`. The saving is the first minus the second. In the Python SDK:

```python
response = client.beta.messages.count_tokens(
    model="claude-opus-5-6",
    messages=[{"role": "user", "content": "Continue our conversation..."}],
    betas=["context-management-2025-06-27"],
    context_management={"edits": [{"type": "clear_tool_uses_20250919"}]},
)
savings = response.context_management.original_input_tokens - response.input_tokens
```

For a response that shows 70,000 original tokens and 25,000 after clearing, the result is 45,000 tokens saved.